**Q: I keep seeing a security company called Kai mentioned alongside Claude. What does it actually do?**

Kai is a cybersecurity startup based in North America, and its product is an AI-native platform for autonomous defense. Claude serves as the platform's analysis layer. With it, the platform investigates security findings, triages them, and remediates them autonomously. That work spans application security, enterprise and infrastructure. Anthropic's customer case study on claude.com, titled "Kai delivers preemptive exposure management with Claude," profiles the company and lists Claude Platform as the product it uses and AWS as its partner.